The setup notes for a genealogy site's records-search agent include a shortcut from the laptop prototype: permit every address so that nothing gets rejected. A new hire is about to copy it to the shared deployment.

The shortcut is `0.0.0.0/0` in `upstream.allowed_ips`, the address allowlist of the proxy in MCP tunnels on Claude Platform (research preview). That allowlist is the proxy's protection against server-side request forgery (SSRF), and `0.0.0.0/0` disables the protection entirely. Avoid it anywhere other than local testing.

If the records server has a legitimate address outside the RFC1918 private ranges, allow the narrowest CIDR (address range) that covers it. For a server at `198.51.100.40`, alongside other upstream MCP servers on `10.x` addresses:

```yaml
upstream:
  allowed_ips:
    - 198.51.100.40/32
    - 10.0.0.0/8
```

The `10.0.0.0/8` line is needed because this list replaces the RFC1918 default.